The three parts of a Claude prompt are phrased in two different ways. Context, which covers what the reply is for, where it goes, and who reads it, is stated as facts. Output format and constraints, which cover the reply's look and what it must stick to or omit, are written as instructions. Developers on Claude Platform should also attach the reason to any instruction whose purpose Claude couldn't guess.